**Worked example: a research assistant that feels slow**

A small team runs a research assistant built on the Messages API, in which Claude calls tools to gather material before it answers. The team has a list of possible improvements and time for only a few of them.

**Step 1: pick the problem.** The sound way to improve a tool-using agent is to start with whatever bothers the developer or the users most, then apply the fix that fits it. Users of this assistant complain chiefly that they stare at an empty screen for a long time. The team therefore takes on the wait first and leaves the rest of the list for later.

**Step 2: shorten the wait.** A typical question leads to three tool calls, and none of them depends on what the others return. Independent calls like these can run in parallel, so the team changes the agent to run them that way.

**Step 3: show what is happening.** Some waiting remains. The team turns on streaming, which lets users see which tool Claude chose while the answer is still on its way.

**Step 4: take the next request.** Users also ask for current information from the web and for calculations on data. The team adds web search and code execution, two tools that Anthropic provides and runs on its own side.

**Step 5: check what else exists.** Before building anything further, a developer opens Anthropic's Tool reference. Code execution, web search and computer use are only three of the tools Anthropic provides, and the Tool reference lists the full set.